Priya runs IT for a logistics firm with two Slack workspaces. She wants Claude to have one set of access everywhere, an extra set for the warehouse workspace, and something more specific in one dispatch channel. She is unsure whether that means three separate installs.

Claude Tag handles this with scopes, the three levels at which a bundle of access can apply. Each scope has a page of its own. Priya opens `claude.ai/admin-settings/claude-tag`, looks under **Claude's access**, and goes to the **Channels** tab. The **Slack** page there reaches every connected Slack workspace and channel. A workspace's page reaches all the channels in that one workspace. A channel's page reaches just that channel, whether it is public or private. Her three needs match the **Slack** page, the warehouse workspace's page, and the dispatch channel's page.